**Study Notes: Onboarding, Upgrade/Upsell and Educational Drip Templates**

Among the eight templates in the email-sequence skill of Anthropic's Marketing plugin are onboarding, upgrade/upsell and educational drip. The other five cover lead nurture, re-engagement, win-back, product launch and event follow-up. The skill treats every template as a framework to begin from, and it has Claude adapt length and content to the goal and audience that the user describes.

**Onboarding: 5-7 emails, 14-21 days**
- Welcome and set expectations
- Quick win to demonstrate value
- Core feature deep dive
- Advanced feature or integration
- Social proof and community
- Check-in and feedback request
- Upgrade prompt or next steps

**Upgrade/upsell: 3-5 emails, 2-3 weeks**
- Usage milestone or success celebration
- Feature gap or limitation the user is hitting
- Upgrade benefits with proof
- Limited-time incentive
- Direct comparison of plans

**Educational drip: 5-8 emails, 4-6 weeks**
- Introduction and what recipients will learn
- Lesson 1: foundational concept
- Lesson 2: intermediate concept
- Lesson 3: advanced concept
- Practical application or exercise
- Resource roundup
- Graduation and next steps

Onboarding and upgrade/upsell occupy the same span, since 14-21 days equals 2-3 weeks, but onboarding fits more emails into it. Onboarding can end on an upgrade prompt, which is the subject of the whole upgrade/upsell template. Educational drip allows the most emails of the three, up to eight, and takes the most time, up to six weeks. Onboarding and educational drip both move from basic to advanced material, the first through product features and the second through three numbered lessons.